Tomás maintains a script that rates comments on a cycling forum. His prompt runs the comment and his instructions together in one paragraph, and he wants a cleaner layout that also points Claude at the scoring tool he defined. The Claude Cookbook's recipe for extracting JSON with tool use (April 3, 2024) offers a simple prompt shape: the input goes inside XML tags such as `<text>` or `<document>`, and a closing sentence names the tool outright.

```python
query = f"""
<text>
{text}
</text>
Use the print_sentiment_scores tool.
"""
response = client.messages.create(
    model="claude-haiku-5-5", max_tokens=4096, tools=tools,
    messages=[{"role": "user", "content": query}]
)
```

This Python code assumes that `text` holds the comment, `client` is `Anthropic()`, and `tools` defines `print_sentiment_scores`. The recipe's sentiment and classification examples set no `tool_choice` parameter. The sentence in the prompt is what directs `claude-haiku-5-5` to the tool.